**Q: New to Claude. How do I get my vendor PDFs into the chat?**

There are two ways to give Claude a file. You can click the (+) button in the chat and upload the files from there, or you can drag them directly into the conversation. For a vendor comparison, add the proposals that you received from each vendor, since those documents are the context Claude uses to compare terms and carry out its analysis. With the files attached, write a message that says what matters for your decision, such as costs, contract terms and features, and ask for a side-by-side comparison spreadsheet.